**How are `ant` commands laid out? I keep guessing at the word order.**

Every command of `ant`, the Anthropic CLI that exposes Claude API resources as shell subcommands, has one shape:

```
ant <resource>[:<subresource>] <action> [flags]
```

The resource comes first, an optional subresource is attached to it with a colon, the action follows as a separate word, and flags go last. Two examples:

```sh
ant models list
ant beta:sessions:events list --session-id session_01...
```

In the first, `models` is the resource and `list` is the action. The second lists the events of one session: `events` is joined to `beta:sessions` by a colon, `list` is again the action, and `--session-id` picks the session. The `beta:` prefix is there because sessions are a beta resource.